**The `YOUR_API_KEY` item in an MCP Registry template**

After running `mcp-publisher init` for a Model Context Protocol (MCP) server, you may find an API key entry in `server.json`, marked as a required, secret string:

```json
{
  "description": "Your API key for the service",
  "isRequired": true,
  "format": "string",
  "isSecret": true,
  "name": "YOUR_API_KEY"
}
```

Its five fields are `name`, `description`, `isRequired`, `format` and `isSecret`. The item belongs to the `environmentVariables` array within the package entry. The template is meant to be edited, and the sample weather server's edit deletes that array before publishing to the MCP Registry, a preview service.